**Pointing a change at the right credential store**

Tomasz maintains a deployment script for a logistics company. The company keeps its agents' credentials in several vaults, the Claude API objects that store credentials for Managed Agents to use during sessions (a beta feature). He needs to edit one of them and is unsure which HTTP method to use and where the identifier goes.

The endpoint he needs is Update a Vault, and its method is POST:

```
POST /v1/vaults/{vault_id}
```

The identifier belongs in the URL path, not in the body. `vault_id` is a string that uniquely identifies the vault being changed. For a vault whose ID is `vlt_011CZkZDLs7fYzm1hXNPeRjv`, Tomasz sends the request to `https://api.anthropic.com/v1/vaults/vlt_011CZkZDLs7fYzm1hXNPeRjv`. In a shell script, he stores the ID in a variable and writes `/v1/vaults/$VAULT_ID`.